In a pipeline with nobody watching, a mid-task question from Claude Fable 5 blocks the work. The prompt should tell the model that no answer will come and that reversible actions following from the original request go ahead unasked. It should also have the model inspect its closing paragraph: a plan, question, list of next steps or promise found there is carried out with tool calls. The turn ends only on completion or when input that only the user holds is missing. These instructions form the system reminder for autonomous pipelines.